A byte limit on span content can be stored on an Anthropic telemetry destination without being in force. This happens while the destination's content mode is `metadata_only`: the number is retained, and it takes effect once the mode is `content`. Terraform users see both settings in the Anthropic Terraform provider's `anthropic_beta_telemetry_destination` data source, the mode as `traces.content_mode` and the retained limit as `traces.max_content_bytes`.